# How Far the `*` Host Reaches in a Claude Tag Allow Entry

A team whose Claude Tag setup does open-ended web research may not be able to list destinations in advance. The Claude Tag API, in beta for Claude Enterprise organizations, offers the host `*` for domain entries, the allow and block rules of a Bundle. It matches every host.

```json
{"match": {"hosts": ["*"]}, "action": {"type": "allow"}}
```

**Where it is accepted.** `*` is valid only in an allow entry, and only as the entry's single host. A block entry can't use it. A wildcard over a top-level domain isn't available as a middle ground, because the API refuses `*.com`. It also refuses names with no dot, like `localhost`. The "Allow all hosts" section of the Claude Tag documentation should be read before `*` is used.

**What the other fields still limit.** The wildcard widens `hosts` and nothing else. The entry above was added without the other `match` fields, so it has the allow defaults: port `443`, every path, and the methods `GET`, `HEAD` and `OPTIONS`. It matches `POST`, `PUT`, `PATCH` or `DELETE` only when they are listed in `methods` or when `methods` is `null`.

**What stays closed.** In an Anthropic-hosted environment, no allow entry gives Claude access to a private network address, to a non-HTTP protocol such as SSH, or to HTTPS on a port other than 443. Adding 8443 to `ports` therefore doesn't open HTTPS on 8443 there.

**Writing it in an SDK.** The `match` object is called `request_match` in Rust and `Match` in C# and Go. In Ruby, the method list is `http_methods`.